A playlist-building assistant on Claude Sonnet 4.6 lets most settings go unstated, and the app fills in usual values afterward: 20 tracks, shuffle off. After more settings were added to its `strict: true` tool, requests began returning `Schema is too complex for compilation.`

In structured outputs on Claude 5.5 and earlier models, each optional parameter roughly doubles a portion of the state space of the grammar compiled from the schema. The remedy for this error, and for reaching the limit of 24 optional parameters, is to make parameters `required` where possible. Settings that always have a reasonable default are good candidates: require them and have Claude provide the default explicitly.

```json
{
  "type": "object",
  "properties": {
    "track_count": { "type": "integer" },
    "shuffle": { "type": "boolean" }
  },
  "required": ["track_count", "shuffle"],
  "additionalProperties": false
}
```

The prompt can state the usual values for Claude to write.